Noor, a product lead at an event ticketing company, is looking over an MCP server her team built. It has one tool per API endpoint, returns long dumps of data and answers mistakes with bare error codes. She wants criteria for judging the design.

The "Strategic Design" part of the quality checklist in the mcp-builder skill's Node/TypeScript guide supplies five. The guide lives in Anthropic's anthropics/skills repository and covers projects already on v1 of the TypeScript SDK. Before finalizing a server, it asks developers to ensure that:

- tools enable complete workflows rather than only wrapping API endpoints
- tool names reflect natural task subdivisions
- response formats optimize for agent context efficiency
- human-readable identifiers are used where appropriate
- error messages guide agents toward correct usage

Noor's server misses the first, third and fifth items, so those go back to the team before release.